Before approving a new integration, a software architect asks how it actually obtains its data: through a supported channel from the vendor, or by some other route. The integration under review is the MeetGeek MCP Server from the Claude marketplace, which connects to MeetGeek.ai, an AI-powered assistant that records, transcribes and analyzes meetings. Its listing answers her question directly. The server is built on top of the official MeetGeek API, and it provides programmatic access to MeetGeek.ai's meeting intelligence capabilities through a structured API interface. Programmatic access means that software, and not only a person clicking through MeetGeek's own screens, can request the meeting data. She writes in her review notes that the foundation is the official MeetGeek API.